**Keeping non-organization mods from running hooks**

A Claude Code plugin can contain a mod, and an administrator may want hooks to run only for mods that count as the organization's. To stop such a plugin from being installed in the first place, use the marketplace policy keys. To keep the hooks of all other installed mods from running, set an option on a built-in plugin under `pluginConfigs` in managed settings: `allowManagedModsOnly`.